**Q: Our Enterprise org has the HIPAA configuration applied to Claude Code and Cowork in local mode. Can we still get the Cowork side panel in Claude in Chrome?**

No. With the HIPAA configuration applied to Claude Code (local mode) and Cowork (local mode), Cowork in the cloud isn't available. On Enterprise plans, turning on the Cowork side panel, where the extension's side panel runs as a Claude Cowork session, starts with enabling Cowork in the cloud. Since that option is unavailable under this configuration, your users keep the classic side panel. Separately, in organizations that have enabled HIPAA, the Claude in Chrome extension itself stays off until an Owner turns it on in Organization settings > Claude in Chrome.